A library-cataloguing vendor is about to go live with its very first approved customer, a city library system. The developer's plan is to let Monday's real workload serve as the test.

Claude Platform asks for a different order. With a first Enterprise Frontier Safeguards (EFS) customer, the setup is verified before any real request goes out. This vendor holds the storage bucket, so it verifies by sending test requests through the workspace with EFS on, each with the library's user profile ID in the `anthropic-user-profile-id` header. Anthropic attributes those requests to the library, which is why the content has to be harmless. Asking Claude to suggest subject tags for a gardening book would do.

A different check applies if the customer holds their own bucket, or if another workspace already sends data to the vendor's bucket.